Fallback values in Inference hooks (Claude Enterprise only) tell an AI security server how to read certain parts of a frame that it doesn't recognize, so that it can still return a verdict.

| Unrecognized input | Treat as |
| --- | --- |
| `content` object with an unknown `type` | `not_sent` |
| `sensitivity_labels` object with an unknown `type` | `not_checked` |
| New `source.client` value | `null` |
| Unknown `reason` value | `null` |